**What a batch tool is made of**

A batch tool, which lets Claude invoke multiple other tools simultaneously, is implemented just like any other tool. It has two parts: a tool specification that tells Claude the tool's name, description and input schema, and a function that handles the call when Claude uses it. In the Claude Academy course "Claude with Amazon Bedrock", the specification is JSON with the name `batch_tool`, and the handling function is written in Python and named `run_batch`.